AI Fluency for pK-12 Train the Trainer on Claude Academy is divided into two parts. Welcome has 1 lesson, about moving from learner to trainer and what it means to facilitate AI fluency for colleagues. pK-12 Train the Trainer Kit has 3 lessons, which cover how to use the kit, the slide deck with its facilitator guide, and the learner workbook.